After learning that a Claude Code slash command can be limited to human use, a cautious freelancer named Olga considers applying the limit to every command in her plugin. A colleague asks whether that is wise.

The frontmatter reference in the plugin-dev plugin advises against blanket use. The field in question, `disable-model-invocation`, stops the SlashCommand tool from invoking a command programmatically when set to true. The reference recommends using it sparingly because it limits Claude's autonomy. Where it is used, the author should document why in the command's comments. The reference also suggests considering whether a command should exist at all if it must always be manual.

For the one command Olga keeps restricted, a production approval, she can record the reason as the reference's own example does:

```markdown
<!--
MANUAL APPROVAL REQUIRED
This command requires human judgment and cannot be automated.
-->
```